An engineering manager has one agent both discover bugs and rate them, and her reviewers have started doubting the ratings because nothing double-checks them. The Claude Cookbook vulnerability detection agent (Claude Agent SDK, Python, April 22, 2026, using `claude-opus-4-7`) runs triage as a separate pass from finding, because re-verifying and re-scoring findings independently of the find agent catches overconfidence cheaply.

The find agent is tuned for recall, so its output usually contains duplicates, such as one root cause reached from two paths, and occasionally a finding that doesn't hold up. Triage is a fresh `query()` call with the `Read` and `Grep` tools. It re-reads the code, verifies each finding against the actual lines, and collapses duplicates by root cause. It deliberately does not inherit the find agent's severity scores. Severity is derived again from reachability across the trust boundaries described in the threat model.